**Q: Can I upload a document to Claude, point to it from my messages, and have it expire on a timer?**

Yes, the Claude Files API covers that workflow. It lets you upload files, reference them in messages and download files, and it handles expiration through `expires_in_seconds`. The API has a defined list of supported file types, so check your document's type against that list first. One caution applies if you are borrowing from older code or examples: anything that uses `files-api-2025-04-14` has documented migration steps to follow. The supported types, the expiration setting and those migration steps are all at `https://platform.claude.com/docs/en/build-with-claude/files.md`.